Microsoft Entra extension attributes are directory data, not a secret store. A Claude for M365 credential saved on one user's attribute is likely readable by that user's colleagues and by any application permitted to read the full profile, and anyone who reads a gateway token can use your gateway as that user. Reserve attributes for non-secret values: URLs, regions, project IDs, and role ARNs. The same caution applies with your own Entra app registration, where keys such as `azure_api_key` or an `otlp_headers` value containing a token should be left out.